**Where to set `CONTENT` mode for tracing on an Anthropic Java client**

Setting the tracing content mode in Anthropic Java SDK code takes two builders, because the value lives one level down in the OpenTelemetry options. The inner builder receives `OpenTelemetryContentMode.CONTENT`, and the outer builder receives the inner result:

```java
var envOptions = OpenTelemetryOptions.fromEnv();
var client = AnthropicOkHttpClient.builder()
    .fromEnv()
    .openTelemetry(envOptions.toBuilder()
        .traces(envOptions.traces().toBuilder()
            .contentMode(OpenTelemetryContentMode.CONTENT)
            .build())
        .build())
    .build();
```

That inner level is the `traces` options of `OpenTelemetryOptions`.